A chat bot for a fan-fiction community gives Claude's notes on uploaded drafts. A member suggests a shortcut command that takes the ID of a stored draft as typed text, so writers can request a second round of notes quickly.

Built on the Files API, that command would be a security hole. Files are accessible across the whole workspace and are not scoped to the end user who uploaded them. If the bot placed a typed `file_id` into a Messages request, any member holding another writer's ID could read that writer's draft through Claude's reply.

A `file_id` must never be accepted from end users or other untrusted sources. The safe version of the command lets the writer choose among their own drafts, while the bot's server finds the matching `file_id` in a user-to-file mapping that the application maintains.